A tool that turns long podcast transcripts into detailed show notes wants Claude to write as much as will fit. Before each request, the developer's code estimates the transcript's token count, subtracts it from the model's context window, and uses the remainder as the output request. The estimate is fiddly and has to be maintained.

The Claude API has a stop reason that removes this arithmetic. A stop reason is the value that tells why a response ended. Introduced on September 29, 2025, `model_context_window_exceeded` allows a developer to request the maximum possible tokens without calculating input size. The show notes tool can skip its subtraction step, ask for the maximum, and then check whether the response's stop reason is `model_context_window_exceeded`, which names the context window as what ended the output.